When Elena joined a university research lab as its systems engineer, a credential already sat in the lab's Anthropic vault, created before anyone used Terraform. She wants Terraform to manage that existing record instead of creating a second one.

The Anthropic Terraform provider, currently in public beta, supports import for `anthropic_beta_vault_credential`, its resource for a credential stored in a vault. Elena can use the `terraform import` command, giving the resource address followed by an ID in two parts: the vault ID, a slash, then the credential ID.

```shell
terraform import anthropic_beta_vault_credential.example_beta_vault_credential '<vault_id>/<credential_id>'
```

She replaces `<vault_id>` with the identifier of the vault holding the credential and `<credential_id>` with the credential's unique ID, which has the form `vcrd_...`. In this command, `example_beta_vault_credential` is the name given to the resource in the Terraform configuration.